**Q: My team keeps its documents and to-do items in Wyatt, and someone told me there's a way to hook it up to Claude. Is that a real thing, and what does it cover?**

Yes, it is real. Wyatt is listed as a plugin in the Claude marketplace, where it carries the label "Anthropic verified." The plugin links Claude to your own Wyatt workspace. Its listing names four things you can work with through that connection: documents, tasks, context, and background agents. So both the documents and the to-do items you mention fall within the areas it describes. The listing puts it this way: "Connect Claude to your Wyatt workspace to work with documents, tasks, context, and background agents." You can find the Wyatt plugin at claude.com/marketplace/plugins/wyatt.